Thousands of applications and community-built servers, from specialized coding tools to enterprise workflow platforms, become reachable to an AI agent or assistant without a separate custom integration for each. Anthropic's October 2025 explainer attaches one condition to this: the assistant must first implement the client side of a shared standard. That piece is the MCP client, and the standard is the Model Context Protocol.